**Worked Example: Three Sliders for a Particle Artwork**

Suppose Claude is following the algorithmic-art skill from the anthropics/skills GitHub repository and has designed a p5.js piece with three numeric parameters: particle count, noise scale and speed. The skill requires a UI control for every parameter and calls for sliders where values are numeric, so this piece needs three sliders.

Each slider follows the markup pattern that the skill gives:

```html
<div class="control-group">
    <label>Parameter Name</label>
    <input type="range" id="param" min="..." max="..." step="..." value="..." oninput="updateParam('param', this.value)">
    <span class="value-display" id="param-value">...</span>
</div>
```

One `control-group` div is added per parameter, which makes three here. In each copy, the `<label>` names the parameter, the range input carries `id`, `min`, `max`, `step` and `value`, the `oninput` attribute calls `updateParam`, and the `value-display` span shows the value.

Claude chooses the details, because the skill treats them as VARIABLE, meaning customized per artwork. That category covers the number of controls, their names, slider min/max/step values and control types, along with the parameters object, the whole p5.js algorithm (setup/draw/classes) and the optional Colors block.

The three divs go in Parameters, the second of four sidebar blocks. Seed comes first and is fixed. Colors comes third and is optional. Actions comes last and is fixed, with Regenerate, Reset and Download PNG buttons.

Before the example is complete, behavior has to match the markup. Moving a slider must update the artwork in real time, and Reset must restore the defaults. The seed controls and the Regenerate, Reset and Download buttons all have to work.